**Every time I ask Claude about my experiments the advice is bland textbook stuff. Is AI just not useful for specialized research?**

Generic replies usually signal missing context. The Claude Academy course AI Fluency for Scientists (beta) teaches that AIs tend to answer generically unless they know about your work. Its section "Give AI the context and goals it needs" covers what an AI has to know to be helpful and how to make that context carry over from one session to the next. By its end you have an AI that already knows your research, your methods and your goals, along with five experiments to try with it.